Choosing the right tools and skills out of the thousands that Atlassian has exposed is part of the job of an assistant built into Jira, Confluence and Atlassian's other apps. Millions of people use this assistant to advance their work from inside those products. Its name is Rovo Chat, and according to Anthropic's case study on Atlassian it runs with Claude as one of its models, in the role of a base agent model.